Subsection 7.3, "Lost to Follow-Up," is one part of the protocol text that Claude generates in Step 3 of the clinical-trial-protocol skill, a Claude Code skill in Anthropic's anthropics/healthcare GitHub repository. Its target length is about 20 lines. It opens with a definition: a participant is lost to follow-up (LTFU) when they fail to return for scheduled study visits and cannot be contacted despite documented attempts. Both conditions are part of the definition, the missed visits and the failed, recorded efforts to make contact.